Sending the client secret in the POST body, sending it through HTTP Basic authentication, or acting as a public client: a refresh call for an OAuth MCP credential in a Claude Managed Agents (beta) vault authenticates in one of these ways. The matching values are `client_secret_post`, `client_secret_basic` and `none`, set in `refresh.token_endpoint_auth.type`. Anthropic directs each such call for an `mcp_oauth` credential to `refresh.token_endpoint`. Enter the token endpoint from the OAuth flow that produced the refresh token, since no change is possible after creation.

```python
"token_endpoint_auth": {
    "type": "client_secret_post",
    "client_secret": "abc123...",
}
```